**Q: Is there a "persistent" cache type for Claude prompt caching? I'd like my prefix to stick around longer.**

No such type exists. The one cache type that Claude prompt caching supports is `ephemeral`. With automatic caching in the Python SDK, you pass it as a top-level argument to `client.messages.create`:

```python
cache_control={"type": "ephemeral"}
```

What you can choose is the lifetime of the entry. By default a cache entry lasts 5 minutes, and setting the 1-hour duration is the way to get a longer lifetime. The type stays `ephemeral` either way, so if 5 minutes is too short for your traffic, change the duration and leave the type alone.